**Q: I've built a few Zoom Meeting SDK Linux bots. My understanding is that you try the OBF token first, drop to ZAK, and use the meeting password last. Does that match the Zoom plugin's advice?**

It does. The resilient bot checklist in the partner-built Zoom plugin's Meeting SDK Linux guide (anthropics/knowledge-work-plugins) says to handle authentication fallbacks in that order: OBF token, then ZAK token, then password. In the guide's join code, the OBF token goes in `app_privilege_token` or `onBehalfToken` and the ZAK token in `userZAK`, if your SDK version has those fields, while the password goes in `psw`.

The checklist adds one more authentication rule: keep tokens fresh by regenerating them before they expire.